`npm install`, `dotnet add package` and `go get` are the commands that install the Anthropic SDK for TypeScript, C# and Go. Each takes a different package name, so the argument has to match the language:

```bash
# TypeScript
npm install @anthropic-ai/sdk

# C#
dotnet add package Anthropic

# Go
go get github.com/anthropics/anthropic-sdk-go/v2
```

In the Claude API quickstart, each command runs inside a newly created project directory, before any code that calls Claude is written.